**The MCP Inspector Docker image**

The Docker image for the MCP Inspector (v2) is built to be small and predictable. Its `node:22-slim` base is pinned by digest, and dependency install scripts never run. `tini` runs as PID 1 to reap the processes that stdio servers leave behind. The Inspector itself runs as the non-root `node` user, which can write only its home directory, while `root` keeps ownership of the installed package.